**Q: I've written plenty of reference docs, so for the body of my Claude Cookbooks notebook I planned one thorough section documenting every feature. Is that what's wanted?**

No, that plan runs against the cookbook-audit style guide in anthropics/claude-cookbooks on two counts. First, the guide says each feature or concept gets its own section in the body of the notebook, which it calls the Core Cookbook Sections. Second, each of those sections "teaches through demonstration, not documentation." The guide also names three things to avoid: feature dumps, over-explaining the obvious and code without context. A single catalog of features would be a feature dump, so split the material by concept and show each one working.